# Worked example: writing product descriptions for a catalog with the Claude API

An online marketplace generates a description for each new listing. Sellers submit free-form notes, Claude calls a tool to fetch the product's specifications, and the finished text is published later.

**Who is waiting?** Nobody, since sellers do not watch the text being generated. That makes the job a candidate for the Batch API. The marketplace's live "rewrite this title" button stays off it, because a user is waiting for that answer.

**What about the tool loop?** The specifications for a listing can be retrieved in advance. The team pre-fetches them and puts them in the prompt, which flattens the loop into one request that can be batched. Flattening should be avoided if it changes how the model reasons, so the team checks the flattened version against its eval, a fixed set of listings with scored outputs.

**How large can a request get?** Seller notes have no length limit, so token counting serves as an ingestion gate in front of the model. On the output side, the prompt specifies the description's shape with an example, and `max_tokens` remains as a backstop. A stop-sequence sentinel, a marker that ends generation, provides an early exit for listings too sparse to describe.

**Which configuration ships?** Each candidate is plotted as eval score against cost per task. The team takes the Pareto frontier, meaning the configurations that no other candidate beats on one axis without losing on the other, and reads the production cutover decision from it.